**How to prepare Claude for a forecast scenarios run**

These steps set up the Claude desktop app to extend a financial driver model (a forecast calculated from underlying assumptions) and run scenarios on it.

1. **Connect your tools.** Claude can work directly with your systems through connectors. Add one connector for each tool that you want Claude to use. Permissions and access stay under your control.

2. **Gather the input files.** Drag the driver model, last quarter's assumptions memo and the headcount plan into a single folder on your machine.

3. **Give Claude access to the folder.** Do this in the Claude desktop app. The folder is now the working folder: Claude reads its inputs there and writes the extended model, the scenario tabs and the memo back to the same place.

4. **Create a project if the work recurs.** When you expect to re-forecast every month, create a project from the working folder. The project keeps the model, memory and scheduled runs attached.

5. **Send the prompt.** Claude Academy recommends this wording:

```
Pull the latest actuals into the driver model, extend it through the next four quarters, and run base, upside, and downside scenarios. For each scenario list the assumptions you changed and by how much, then write a one-page memo explaining what drives the difference between them in plain English for the leadership review.
```

After the run, look in the working folder for the extended model, the scenario tabs and the memo.